**`injection_location`**

`injection_location`, found at `items.auth.environment_variable.injection_location` in the `anthropic_beta_vault_credentials` data source of the public beta Anthropic Terraform provider, reports where in an outbound request a vault credential's secret value is substituted. It has two read-only Booleans. `body` tells whether the placeholder is substituted in the request body, and `header` tells whether the placeholder is substituted in request header values.

```text
items.auth.environment_variable.injection_location.body
items.auth.environment_variable.injection_location.header
```